**Migrating per-user update polling to one stream**

A single request stream covering the whole organization can deliver the same chats that `user_ids[]` plus `updated_at.*` filters returned on the Claude API compliance endpoint `GET /v1/compliance/apps/chats`. That older combination is deprecated, with rejection after 2026-09-22. Migration takes three changes: drop `user_ids[]`, sort with `order_by=updated_at`, and page forward using the `after_id` cursor, whose value is the `last_id` of the most recent response.

```http
GET /v1/compliance/apps/chats?order_by=updated_at
GET /v1/compliance/apps/chats?order_by=updated_at&after_id={last_id}
```